Collecting a whole member roster into one array is a short job in TypeScript, since the SDK handles the paging of the Claude Admin API (the API for managing an Anthropic organization). Results arrive in pages, and a `for await` loop continues through all of them. The list comes from `client.beta.organization.users.list({ limit: 10 })`, which takes its options as an object and is present in SDK releases from August 26, 2026 on.

```typescript
const members = [];
for await (const member of client.beta.organization.users.list({ limit: 10 })) {
  members.push(member);
}
```